**Q: We're planning a live poll plus a small dashboard inside a Zoom App, and we already have a backend. My colleague says we should let the backend own the state and push updates over sockets. Does that fit?**

Your colleague's plan matches what the Zoom plugin's Collaborative Apps guide, in Anthropic's knowledge-work-plugins repository, calls server relay. In that pattern the app's own backend is the source of truth, and participants talk to it over Socket.io or WebSocket. The guide lists it as best for polls, games and dashboards, so both of your features fall within it. Its complexity is rated medium, sitting between SDK messaging (low, using `connect()` and `postMessage()`) and CRDT sync with Y.js and WebRTC (high).